Halfway through adding tracing to a Go script that has Claude write captions for a bakery's product photos, a developer is stuck. A console exporter exists in a variable called `exporter`, but nothing connects it to the Claude calls, and the name `sdktrace` doesn't match any package the developer can find.

The missing link is an OpenTelemetry tracer provider, which creates spans and passes them to the exporter. For a console-tracing setup with the Anthropic Go SDK it is built this way:

```go
provider := sdktrace.NewTracerProvider(sdktrace.WithSyncer(exporter))
defer provider.Shutdown(ctx)
otel.SetTracerProvider(provider)
```

`sdktrace` is an import alias, written as `sdktrace "go.opentelemetry.io/otel/sdk/trace"`, which explains the failed search. The exporter goes in through `sdktrace.WithSyncer`, and the deferred `provider.Shutdown(ctx)` follows directly after construction. The last line registers the provider, and it must run before the first SDK call that should be traced.